**The plugin we approved bundles a connector. Where do I control that connector?**

*I figured making the plugin available in claude.ai would decide the connector question too.*

The connector has its own control. In a Claude Team or Enterprise organization, you choose which connectors members can add at **Organization settings > Connectors** (https://claude.ai/admin-settings/connectors). That choice includes connectors that come bundled with a plugin. A plugin's availability, meaning whether it's hidden, available to install, installed for everyone, or required, is a separate setting in **Plugins & skills** or on the **Plugins** page. When you roll out a plugin that bundles a connector, check the **Connectors** page as well as the plugin's availability.